**Our Messages API custom tools run fine on Amazon Bedrock (bedrock-runtime), so I assume Claude Managed Agents supports them there too?**

That doesn't follow, because availability differs by API. Through the Messages API, custom tools work with every Claude model on seven platforms: the Claude API, Amazon Bedrock, Amazon Bedrock (bedrock-runtime), Claude Platform on AWS, Claude Models on Google Cloud (Anthropic managed), Claude Models on Google Cloud (Google managed) and Microsoft Foundry.

For Managed Agents, custom tools are listed on four of those, again with all models:

- Claude API
- Amazon Bedrock
- Claude Platform on AWS
- Claude Models on Google Cloud (Anthropic managed)

Amazon Bedrock (bedrock-runtime) is a separate entry from Amazon Bedrock. Like the Google managed offering and Microsoft Foundry, it has only Messages API availability listed for custom tools.